Consider a company with two organizations, one for its own traffic and one for the traffic of customers to whom it offers the Enterprise Frontier Safeguards (EFS) beta. Only the second follows different rules for recording Anthropic personnel access to covered data, whether it runs on Claude Platform on AWS, Claude Platform, or Claude Models on Google Cloud (Anthropic managed). That recording is Access Transparency, and the Anthropic account team can tell the company where it is already on.